**Who controls what: four owners of an MCP setup in Claude Managed Agents**

A working connection between Claude Managed Agents (beta, header `managed-agents-2026-04-01`) and a Model Context Protocol (MCP) server depends on settings in four places.

*The agent* names each server and its URL in `mcp_servers`. It holds no tokens.

*The vault* holds the secrets. A vault is a set of credentials that you register a single time and afterwards refer to by ID. An MCP credential in a vault is of type `static_bearer` or `mcp_oauth`. The agent doesn't point at the vault; each session does, through the `vault_ids` list, shown here in the Python SDK:

```python
session = client.beta.sessions.create(
    agent=agent.id,
    environment_id=environment.id,
    vault_ids=[vault.id],
)
```

The same list is `vaultIds` in Java, `vaultIDs` in PHP, `VaultIds` in C# and `VaultIDs` in Go.

*The environment* carries the networking rules. When its networking is `limited`, the host of every MCP server on the agent is compared with `allowed_hosts` as the session is created, and one unlisted host is enough for a 400 error. Whoever maintains the environment can add the host, or set `allow_mcp_servers` to `true` in the networking settings, which removes that comparison.

*The organization* has the broadest control. An organization admin can disable the MCP connector in the Claude Console, and this affects sessions that use MCP servers however the agent, vault and environment are configured. Amazon Bedrock has no such Console setting; there, AgentCore Gateways also take the place of server URLs.